**Q: My coding assistant runs cheap for small edits and thinks harder for refactors, all in one conversation. How do I keep my cache hits doing that on Claude Fable 5.2?**

Move the change into the conversation itself. Effort controls how deeply Claude Fable 5.2 thinks. Rather than sending a different `output_config.effort` from one request to the next, add a per-message effort message, which has `role: "system"`, at the point where the level should change. That adjusts effort partway through the conversation without losing prompt cache hits.

Two conditions apply. Per-message effort is in beta, and it isn't offered on every platform, so check that yours supports it before you rewrite the code.